**I filter the legacy usage report by `service_account_ids[]`. Do I have to look up different IDs for the Usage and Cost Analytics API?**

The IDs stay the same, but the parameter changes. The beta Analytics API folds users and service accounts into one concept, the actor, which is the identity behind a request. Pass your existing tagged IDs in `actor_ids[]`, which replaces both `account_ids[]` and `service_account_ids[]` from the legacy Usage and Cost API.

For grouping, `group_by[]=account_id` and `group_by[]=service_account_id` give way to `group_by[]=actor` or `actor_type`. Read the identity from `actor.user_id` or `actor.service_account_id`. One more filter was renamed while you're in that code: `context_window[]` is now the plural `context_windows[]`.